The `goal` entry in `_state.json` records what a hillclimb on a Claude-powered app is optimizing. This example targets lower cost while holding accuracy:

```json
"goal": {"target": "cost_usd", "direction": "lower", "hold": ["accuracy"]}
```

Storing the goal in the state file matters when the eval loop is picked up later, because it keeps a resumed session from silently reverting to climbing the score.